**An organization-wide change with no way back**

Picture an Owner on Claude Enterprise who adds an Azure Key Vault key just to look at the result. From then on, each person in the organization finds certain features disabled or altered, and the Owner cannot undo the step, remove the key or replace it. A safer first test uses another organization set aside for the purpose. The step in question is adding a customer-managed encryption key, or CMEK.